Weather simulations for a crop-planning service take about nine hours, longer than an ordinary MCP tool call may last. The developer has worked around this with a "check again" tool that the agent calls repeatedly.

MCP Tasks in Claude Managed Agents (beta, header `managed-agents-2026-04-01`) fit this case. An MCP server can run a call as an MCP Task, which may outlast the usual MCP tool time limit and stay open for up to 24 hours. Meanwhile the agent is free to do other work, and the script that made the call receives the result when the task ends.

The session must have async tools. The MCP server must support both the MCP Tasks extension and protocol version `2026-07-28`. The MCP server determines which calls become MCP Tasks, so that choice is made in the simulation server.